**When an `installationPreference` change takes effect**

`installationPreference`, the field in `.claude-plugin/plugin.json` that sets whether a plugin in the system-wide `org-plugins/` directory installs automatically, takes effect at a sync in Claude Desktop on 3P. After an administrator edits the value, for example from `"available"` to `"required"`, the change applies at the next sync. Claude Desktop syncs at two moments: when the app launches and when a session starts.

```json
"installationPreference": "required"
```